Three independent signs mark an open incident as possibly abandoned in an oncall-kit channel: its thread has been quiet past the policy window, the alert feed contains nothing that names it, and the latest finished run does not show its symptom. When the lifecycle sweep, a scheduled routine, turns up all three, the Claude agent asks humans to close the incident or post an update, attaching a one-line evidence summary that makes disagreement cheap. The incident remains open. This flag, the only state Claude reports unprompted, is called `stale`.